# Three jobs that combine code and browser work in Claude Code

Claude Code gains browser automation from the Claude in Chrome extension, in the CLI or the VS Code extension. It needs Chrome, Edge, or another Chromium-based browser, a Pro, Max, Ultra, Team, or Enterprise plan, and a `/login` sign-in. The three jobs below differ in what you supply and what Claude returns.

| Job | What you give Claude | What Claude does |
|---|---|---|
| Testing a local web app | An address such as localhost:3000 and a scenario, such as submitting a login form with invalid data | Navigates to the local server, interacts with the form, and reports what it observes |
| Debugging with console logs | A page and the patterns to look for | Reads console messages and can filter by pattern or error type |
| Repetitive data entry | A local file such as `contacts.csv` and a web interface such as a CRM | Reads the file, navigates the interface, and enters each record's data |

Console debugging rewards a narrow request. Logs can be verbose, so "check the console for any errors when the page loads" serves better than asking for everything the console printed.

Data entry draws on both sides of the integration, the file on your machine and the page in the browser:

```text
I have a spreadsheet of customer contacts in contacts.csv. For each row,
go to the CRM at crm.example.com, click "Add Contact", and fill in the
name, email, and phone fields.
```

Claude shares your browser's login state, so it can reach a CRM you are already signed into. At a login page or CAPTCHA it pauses for you. Approve the site when Claude Code asks so that Claude can act on it.